`thinking` blocks from Claude Fable 5.2 carry the model's reasoning and are tied to the account that produced them. If a request from a different account sends them back, the API drops them. This matters for stored conversations, such as saved histories that are replayed after a migration from Claude Opus 5.5. Each conversation should go back through its originating account, or through an account linked to that one, so that the blocks are kept.